Report mode is Mode 2 of the entity-compliance skill in the corporate-legal plugin (`anthropics/claude-for-legal`). Working from the compliance tracker, it surfaces upcoming filing deadlines and flags items that are overdue. Unless another window is chosen, it looks ahead 90 days. The optional `--days` flag accepts 30, 60, 90 or 180:

```
/corporate-legal:entity-compliance --report [--days 30|60|90|180]
```